Sometimes a job needs to move before a missing detail can be confirmed. In that case Claude is told to make an assumption and state it inside the proposal, in customer-visible text. The sample wording says the quote assumes roof access by existing ladder and names an added USD 1,800 if a crane or lift is required. This practice is called "Assume, in writing" in the proposal-builder skill of Anthropic's Small Business plugin, where the alternative for a gap is to ask the owner.